**An array that must not be sorted**

A podcast-hosting team normalizes every JSON response before storing it, which includes sorting string arrays so diffs stay tidy. They now plan to store proofs that Access Transparency events were logged.

That habit would discard information. In the transparency log, a beta part of Access Transparency read through the Compliance API, an inclusion proof shows that one event is a leaf of the log's Merkle tree. The `transparency_log_inclusion_proof` response carries it in `hashes`:

```json
"hashes": [
  "mUdyOWMp0zXIq0CDMvSYDUSBl9yAvnTZzdm51RwWpUM=",
  "yR6tDHkAhKvdQSLqQATVjXOo4GM3FDyiKF2XCKTtMUI=",
  "..."
]
```

Each string is a base64 sibling hash on the audit path, and the order runs from the leaf up to the root. Keep the array in the order it was served. The other input to the check is the event itself: verify the proof against the event bytes you fetched from the Activity Feed.